**Q: Our machines have more than one `ssh` binary installed. On a 3P deployment of Claude Desktop, which one gets picked for SSH sessions, and can I pin a specific one?**

You can pin it with `sshClientPath`, a beta setting that Claude Desktop v1.46388.1 (2026-09-04) added for third-party (3P) deployments. Its value is the absolute path of the OpenSSH program the app runs for SSH sessions, so give it a full path rather than a bare command name.

When `sshClientPath` is unset, the app uses the first `ssh` on the user's PATH. With several binaries installed, the PATH order on each machine then decides which one runs.